**Rate-limit headroom for the Claude Cookbook latency recipe**

Rate-limit headroom is a prerequisite of "Multi-agent teams under latency pressure and budgets", a Python recipe in the Claude Cookbook. Up to five agents, one lead and as many as four helpers, call the Claude API at once. On a lower tier, the `anthropic` SDK retries automatically, so the shortage does not surface as errors. It shows up as extra wall-clock time added to the run.